`OfTool` is the field of `anthropic.ToolUnionParam` that holds a custom tool in the Anthropic Go SDK. It takes a pointer to a `ToolParam`, the struct in which you give your tool a name, a description and an input schema. The wrapping `anthropic.ToolUnionParam{OfTool: &t}` is required before the tool goes into the `Tools:` field of a request to the Claude API.

```go
t := anthropic.ToolParam{
    Name:        "get_weather",
    Description: anthropic.String("Get current weather for a city"),
    InputSchema: anthropic.ToolInputSchemaParam{
        Properties: map[string]any{
            "city": map[string]any{"type": "string"},
        },
    },
}
tools := []anthropic.ToolUnionParam{{OfTool: &t}}
```